A developer at a language-tutoring company has finished testing Claude account login and is ready to open it to every learner. The company's organization has its default workspace in the EU, and the developer can't get the submission out of the Claude Console.

This is expected for Sign in with Claude, which is in beta. When an organization's default workspace is in the EU, the Console can't send an OAuth app for review, and it can't send a change to an app for review either. Moving to a different workspace doesn't help, because the Console sends reviews only from the default workspace.

The route is to contact Anthropic support at https://support.claude.com/en/articles/9015913-how-to-get-support. The tutoring company should expect to do the same later for changes that need review, such as a new app name or logo.